**Typing a message and sending it in the same turn**

Claude can return a `left_click` on a message field, a `type` call with the text, and a `key` call pressing Enter, all in a single response. The last call might send the message. Messaging is among the actions a person should confirm, along with accepting terms, making purchases, and modifying accounts, so a gate that fires only between turns is too coarse. Run the confirmation check before every individual call, inside the executor that your application provides for the browser use tool (`browser_toolset_20260801`).